Managed Agents offers interleaved thinking, Claude's reasoning between tool calls, on three platforms: the Claude API, Claude Platform on AWS and Claude Models on Google Cloud (Anthropic managed). On each one, the models are the same ones that the platform marks as available in the Messages API. The beta models, Claude Opus 4.5 and Claude Haiku 4.5, are not included. Amazon Bedrock and Amazon Bedrock (bedrock-runtime) list the feature for the Messages API only.